`diagnostics` is the object that switches on cache diagnostics for a request to `/v1/messages`. With it present, the Messages API can compare the request against an earlier one and report where the prompt prefix diverged. Every model supports it, on two platforms: the Claude API and Claude Models on Google Cloud (Anthropic managed). This Python SDK call opts in on a first turn, where `None` means there is no earlier response to compare.

```python
client = anthropic.Anthropic()

response = client.beta.messages.create(
    model="claude-opus-5-6",
    max_tokens=1024,
    cache_control={"type": "ephemeral"},
    system="You are an AI assistant analyzing a large document. <document>...</document>",
    messages=[{"role": "user", "content": "Summarize section 1."}],
    diagnostics={"previous_message_id": None},
)
```